Action cards and prompts in the Claude iOS app are how Claude offers its integrations with the device's apps, such as Messages, Mail, Calendar and Reminders. When Claude determines that one of these features would be helpful, it suggests the feature automatically. The suggestion appears within the conversation as a card or prompt, which lets the user review what Claude proposes and then take action with Claude's help.